Before a quarterly review, account director Samuel needs a summary of hours and finances across his clients, plus a written brief his team can comment on. Both live in his agency's Productive workspace. The Productive connector for Claude has two areas for this. Reporting lets Claude query reports across budgets, time, financials, projects and people. Docs lets Claude create, edit and delete pages and comments in Productive. Samuel can ask Claude to query the time and financial reports he needs, then have it create a page in Productive with the brief. When a colleague leaves an outdated comment on the page, he can ask Claude to edit or delete it, subject to his permissions in the app.